Adding tool search to a Claude API request in C# has one requirement that is easy to miss: the tool definition needs its `Type` written out by the caller. The feature itself is non-beta in the Anthropic C# SDK and runs on `client.Messages.*`. The value to assign is `ToolSearchToolRegex20251119Type.ToolSearchToolRegex20251119`, on the class `ToolSearchToolRegex20251119`:

```csharp
Tools = [new ToolUnion(new ToolSearchToolRegex20251119 { Type = ToolSearchToolRegex20251119Type.ToolSearchToolRegex20251119 })]
```